Four kinds of failure are counted by Anthropic's code-modernization plugin for Claude Code: python missing, a block from a permission rule, model errors, and errors in the plugin's own scripts. It also counts the commands run and how far a system gets, and notes its environment: operating system, python status and Windows path problems. Once for each version and machine it states that environment when a session starts. All figures are whole numbers, and a switch turns collection off. The 1.0.0 changelog calls these usage counts and points to the README's Telemetry section.